Customers on Claude Team and Claude Enterprise were the groups Anthropic named as having access when it released a way to measure Claude Code's effect on team velocity. That release took place on January 29, 2026, with the feature in beta. Its name is contribution metrics, and it tracks pull requests shipped and code committed with Claude's help.